An inventory of Claude's service logins at a furniture-rental marketplace is keyed by credential ID. After an administrator swapped a secret without using the team's scripts, later events referred to an ID that the inventory had never seen.

The Activity Feed event that explains this is `ccr_agent_proxy_credential_rotated`. Claude Tag records it when a Bundle credential's secret is replaced outside the Claude Tag API. It holds the credential's `id` before the change in `previous_credential_id` and its `id` after the change in `credential_id`.

On this event, the inventory should find the row matching `previous_credential_id` and re-key it to `credential_id`. It should not depend on `profile_id` for the Bundle's `id`, since some replaced secrets lack it. The event exists only if the Compliance API was on. The Claude Tag API is a Claude Enterprise beta.